**Q: If I hand Claude a template under the 3-statement-model skill, it fills in the whole thing and gives me the finished model in one go, correct?**

It is told not to. The 3-statement-model skill in Anthropic's anthropics/financial-services repository instructs Claude against populating the model end-to-end and presenting it complete, so that errors are caught early. Claude is to show its work and confirm with you at five checkpoints:

1. After mapping the template's tabs and sections, before touching any cells.
2. After populating historicals, confirming that values and periods match the source data.
3. After Income Statement projections, with subtotal checks run.
4. After the Balance Sheet, showing the balance check for every period.
5. After the Cash Flow Statement, showing the cash tie-out before finalizing.